An editor at a cookbook publisher clicks "remove" next to a superseded chapter draft, and the developer has to make that button take the draft out of the agent's running workspace. The first attempt passes the ID from the original upload.

That is the wrong identifier. In Claude Managed Agents (beta, header `managed-agents-2026-04-01`), a file attached to a session is a resource with its own ID, such as `sesrsc_01ABC...`, which is returned when the file is added or when resources are listed. Removal goes through `DELETE /v1/sessions/{session_id}/resources/{resource_id}`. In Python, with `resource` being the object from the add call:

```python
client.beta.sessions.resources.delete(resource.id, session_id=session.id)
```

The resource ID is the positional argument, and the session ID is passed by keyword. If the resource ID was never saved, `client.beta.sessions.resources.list(session.id)` returns it. The CLI equivalent is `ant beta:sessions:resources delete`.